**A record looks fresh, but nobody studied**

Stefan's team dashboard labels a column "last studied." A designer objects that it shows yesterday's date although she has not opened her Claude Academy course in weeks.

The column is fed by `updated_at` from the Claude API's List Academy Enrollments endpoint, `GET /v1/organizations/academy/enrollments`. On a `BetaAcademyEnrollment`, that field is an RFC 3339 timestamp holding whichever of three events happened last:

1. Claude Academy recorded the enrollment.
2. `status` or `badge_issued_at` most recently changed.
3. The member moved the enrollment to this organization.

If the designer moved her enrollment to the company's organization yesterday, the third event accounts for the date. Stefan renames the column "record last updated" and reads `status` for progress.

This endpoint exists for Claude Enterprise organizations only, not for Claude Platform (Claude Console) organizations or organizations with HIPAA readiness enabled.